A webhook event arrives at your routing service, sent by the support ticket system that your team uses (Zendesk, for example). In response, the service has Claude classify what the customer's ticket is asking for, and it routes the ticket according to that intent. Your code runs because the ticket system triggered it, and the arrangement depends on a publicly exposed endpoint. This pattern for integrating Claude ticket routing goes by the name push-based integration.